Finding out why a Claude prompt missed the cache can mean manually checking that cached sections, `cache_control` markers, and request settings stayed the same from one call to the next. Much of that work can be handed to the API itself, which can compare one request with the one before it and say which part of the prompt diverged. The prompt caching tool that does this is cache diagnostics.